**Q: I wrote a couple of tool definitions for Claude and want to test them against a batch of tasks. What do I pass to the evaluation function in the cookbook, and what comes back?**

The Claude Cookbook "Tool evaluation" notebook (Python, published September 10, 2025) has one entry point for this:

```python
def run_evaluation(eval_path: str, tools: list[dict[str, Any]]) -> str:
```

The first argument, `eval_path`, is the path to an XML evaluation file, which holds tasks made of a prompt and an expected response. The second, `tools`, is your list of tool definitions, each a dictionary such as one with `name`, `description` and `input_schema`. The function runs every task in the file against those tools and returns a formatted report as a single string. It prints progress messages while it works, but you print the report itself after the call returns.